**Offboarding procedure: ending a customer's link from a Python back end**

When a contract ends, the owner of a Claude Platform OAuth app can unlink the customer in code. The service is a Beta Service under your agreement with Anthropic and the Service Specific Terms: it can change and might not be suitable for production use.

**Gather the IDs.** You created a user profile (`uprof_…`) in your organization to link this customer, and linking produced a connection (`ocon_…`) between that profile and their Claude organization.

**Pick a route.** The unlink endpoint authenticates with your operator service account's Workload Identity Federation access token, from a rule scoped `workspace:developer`. The other route, `auth.claude.com`, authenticates with the app's client authentication and is used here.

**Supply the assertion.** The client assertion is a JWT for your app's **Expected audience**. Point `CLIENT_ASSERTION_FILE` at a file containing it (in samples that show `YOUR_CLIENT_ASSERTION_JWT`, paste it there).

```python
import os
from pathlib import Path

import httpx2  # comes with the Anthropic SDK

assertion_file = Path(os.environ["CLIENT_ASSERTION_FILE"])

response = httpx2.post(
    "https://auth.claude.com/v1/oauth/revoke",
    json={
        "connection_id": "ocon_01HV9Z",
        "client_id": "clid_01ABcDeFgHiJkLmNoPqRsTuV",
        "client_assertion_type": "urn:ietf:params:oauth:client-assertion-type:jwt-bearer",
        "client_assertion": assertion_file.read_text().strip(),
    },
    timeout=10,
)
if not response.is_success:
    raise RuntimeError(f"Revoke failed: {response.status_code} {response.text}")

print(response.json()["revoked_connection_ids"])
```

Unlinking stops new requests that bill the customer until you exchange the code of a new approval.

**Look at the status afterward.** Send `GET https://api.anthropic.com/v1/user_profiles/uprof_01HV9Z?oauth_app_id=clid_01ABcDeFgHiJkLmNoPqRsTuV`, substituting your profile ID and client ID. Include `authorization: Bearer $ANTHROPIC_AUTH_TOKEN` (the service account's token, with the variable set only where cURL runs), `anthropic-version: 2026-10-21` and `anthropic-beta: user-profiles-search-2026-08-30`. Make this call over HTTP, since the SDK omits `oauth_app_id`.